**Q: Returning `{ allow: false, reason }` from an ask callback should be safe on any version of the Anthropic Sandbox Runtime, since it says allow is false. Agree?**

A: No. Older releases allowed a connection on any truthy callback answer, such as `1`, a string or any object, so they would read that object as an allow. The first release after 0.0.79 changed the network filter: truthy values other than `true` now deny. `SandboxManager.askCallbackDenyReason` is `true` on a release that understands the object, so check it and deny with a plain `false` where it is absent:

```typescript
const deny = (reason: string) =>
  SandboxManager.askCallbackDenyReason
    ? { allow: false as const, reason }
    : false
```

The ask callback passed to `SandboxManager.initialize` can then return `deny(...)`.